# Support reply: async tool errors on a message thread

Hello,

You reported several failures from a Claude Messages API integration that uses async tools on a message thread. Here is how to handle each.

**Telling them apart.** The wait tool errors are 400 `invalid_request_error` responses, issued before Claude is called. Most messages lead with the path of the offending block or field. For example, `messages.2.content.0` means the first block of the third message. Because you use a thread, a request that sends a result can also return a 404 `thread_not_found`.

**The wait tool was withdrawn by a `tool_removal` block.** No replay is needed. Include the `tool_addition` block in the continue request that sends the result, in a `system` message after the last `user` message:

```json
{
  "role": "system",
  "content": [
    {
      "type": "tool_addition",
      "tool": { "type": "tool_reference", "name": "wait" }
    }
  ]
}
```

If you later run without a thread, keep that message in `messages` on subsequent requests.

**The wait tool was never declared.** A continue request can't send `tools`. Replay the conversation in a new create request that declares the wait tool.

**A `tool_addition` block defined your own tool named `wait`.** That tool displaced the wait tool, and the repair edits a `system` message. In your copy of the conversation, rename the tool in each defining block and in its earlier calls, or remove the block if Claude never called it. Add the wait tool back if a `tool_removal` block also withdrew it. Then replay everything in a new create request. Editing a message that was already sent invalidates the prompt cache from that point on and can fail the prefix check for later thinking blocks.